Attaching a file to a Gmail message or saving one to Google Drive became something Claude could do in third-party (3P) deployments of Claude Desktop on 2026-12-29, in v20.10192.0. OneDrive and SharePoint were reachable as save targets only for organizations that hosted their own Microsoft 365 connector. These abilities depended on `mcpFileUploadsEnabled` being `true`.